Whether a team's protein-binder project is in scope depends on the use case its organisation declared to the program and had approved. Published categories only show the nearest fit, and for de novo binder design against a human therapeutic target with open-source tools those are "Drug and countermeasure discovery and preclinical support" and "Bioinformatics, computational biology, and research data infrastructure". This is the position of the Binder Gauntlet guide in the anthropics/life-sciences repository, which calls such work mainstream discovery computational biology and places it under the program's Standard Use grant. Anyone unsure of the category is told to ask their program contact.